How many tokens does this Messages request hold? A Rust program that already has `params` ready for `client.messages().create(...)` can ask the Claude API using those same params. With Anthropic's Rust SDK, which is in beta, convert them by reference into the counting form and send that to the token counting method. The whole expression is `client.messages().count_tokens(MessageCountTokensParams::from(&params))`.